# Code review: a telemetry destination check that cannot fail

A teammate submitted this shell script to verify a telemetry destination with the Claude API's beta Test a Telemetry Destination endpoint:

```bash
for attempt in 1 2 3; do
  status=$(curl -s -o /dev/null -w '%{http_code}' \
    https://api.anthropic.com/v1/organizations/telemetry_destinations/$DESTINATION_ID/test \
    -X POST \
    -H 'Content-Length: 0' \
    -H 'anthropic-version: 2026-10-21' \
    -H "Authorization: Bearer $ANTHROPIC_API_KEY")
  [ "$status" = "200" ] && echo "destination works" && break
done
```

**The request itself is correct.** It is an empty POST to `api.anthropic.com` with `Content-Length: 0`, the version header and a bearer token.

**The success check is wrong.** The script discards the body and trusts the HTTP code, but this endpoint returns 200 regardless of whether the destination answered with a 2xx status. A destination that never took the span would still print "destination works". The verdict lives in `result.type`. The value `success` means that the destination responded to the test span with a 2xx status. The value `failure` means that the span was not delivered, and the `error` field of that result gives the reason.

**The loop is too fast.** Tests of one destination should be 10 seconds apart, and a request sent sooner may receive status 429.

A corrected version keeps the body and waits between attempts:

```bash
for attempt in 1 2 3; do
  body=$(curl -s https://api.anthropic.com/v1/organizations/telemetry_destinations/$DESTINATION_ID/test \
    -X POST \
    -H 'Content-Length: 0' \
    -H 'anthropic-version: 2026-10-21' \
    -H "Authorization: Bearer $ANTHROPIC_API_KEY")
  [ "$(echo "$body" | jq -r '.result.type')" = "success" ] && echo "destination works" && break
  echo "$body" | jq '.result.error'
  sleep 10
done
```